Making room comes before requesting a token when a Claude Enterprise MCP tunnel install moves to the correct tunnel ID. An Owner counts the other certificate authorities (CAs) that remain unrevoked under **Certificates** on the correct tunnel, and finding two means revoking an unused certificate there to stay within the tunnel maximums. Next, the Owner provides a setup token, which Helm installs store in a Secret. This sequence is for an install with a CA that setup created.